The React Native Meeting Embed flow in the partner-built Zoom plugin for Claude (anthropics/knowledge-work-plugins) names three conditions for its use. The iOS/Android app already uses React Native. The app needs Zoom meeting join/start inside its own navigation. The team wants the Zoom Meeting SDK UI delivered through the React Native wrapper, and not a custom video stack.